To validate the verification status of a FHIR Condition, a server checks for `unconfirmed`, `provisional`, `differential`, `confirmed`, `refuted` or `entered-in-error`. The clinical status field has a separate list: `active`, `recurrence`, `relapse`, `inactive`, `remission` and `resolved`. These value sets for `verificationStatus` and `clinicalStatus` are given by the fhir-developer-skill, which Anthropic ships in the Claude for Healthcare plugin of the anthropics/healthcare repository.